The context editing beta began on the Claude API on September 29, 2025. Context editing offered strategies for automatically managing conversation context. Its initial release supported clearing older tool results and tool calls when a conversation approached token limits. Thinking block clearing (`clear_thinking_20251015`) followed as an expansion on October 28, 2025.